Akil — New York City, a Claude marketplace plugin with read-only access to public records, includes tools for agencies, oversight and campaigns. Among them are:

- `akil_311_complaints`
- `akil_agency_rules`
- `akil_agency_staffing`
- `akil_audit_history`
- `akil_bp_ulurp_recommendations`
- `akil_campaign_finance`
- `akil_campaign_bundlers`

The plugin's coverage is focused on New York City.